**What shape a Python upload server returns**

When a Claude connector written in Python accepts a user's file, its handlers return plain dictionaries. This applies to the low-level `Server` in `mcp` 2.3.0 with the experimental `io.modelcontextprotocol/files` extension. The dictionary below asks Claude to upload a file. Here `target` says where the file goes, and `request_state` is a string that Claude sends back on the second call.

```python
FILES = "io.modelcontextprotocol/files"

return {
    "resultType": "input_required",
    "requestState": request_state,
    "_meta": {FILES: {"uploads": [target]}},
}
```

Every result dictionary includes `resultType`. A result that answers `tools/list` carries two further keys, `ttlMs` and `cacheScope`.